**Q: I'm new to this. I just installed the Aikido Security plugin in Claude Code, and I gather it needs some kind of key. Where do I get one, and where does it go?**

The Aikido Security plugin, which scans your code for security issues, needs an Aikido API key. You get one at app.aikido.dev by going to Settings → Integrations → IDE Plugins. With the plugin installed, configure the key by running the setup command in Claude Code, putting your real key in place of `your-api-key`:

```
/aikido:setup your-api-key
```

Once that is done, you can use `/aikido:scan` to scan modified or new files.